Three servers share the load for a patent search tool built on self-hosted Claude Managed Agents, and its operator has been thinking of capacity as one pooled number. Each big search has an agent write a script that launches a crowd of helper agents, one per filing, and those bursts regularly push toward 128 agents on a machine.

That pattern is a dynamic workflow, a beta feature in which the server runs the agent's script in the background as a workflow run. With `scheduler.max_concurrent_turns` at its default, a single server runs up to 128 workflow agents at once. When runs often get near that count, the recommended size is 4 vCPUs and 8 GiB of memory, and it applies per server. The operator therefore gives all three machines that size instead of splitting it among them. A deployment that uses the Files API adds 1 GiB to each.